Changing which OAuth scopes an `ant` CLI profile requests from the Claude API takes two steps, and the first does nothing visible alone. Editing the stored setting does not rebind credentials that were already issued. A new `ant auth login` under the same profile is what makes the new set apply. The setting itself is the `scope` config key, edited with `ant profile set`.